An operations lead at a catering company keeps an inventory of everything her team adds to Claude. A colleague has asked for a hotel-finding add-on, and she wants to record exactly which functions it brings.

The add-on is DirectBooker, a plugin in the Claude marketplace for finding hotels and booking them direct. Its listing names seven tools, the individual functions that the plugin provides:

- `hotel-search`
- `hotel-details`
- `hotel-availability-lowest-direct-rate`
- `hotel-lookup-by-name-and-coordinates`
- `hotel-lookup-by-google-place-id`
- `hotel-photos`
- `create-context`

Six names begin with `hotel-`, and `create-context` is the exception. Two of the six are lookups, one named for name and coordinates and the other for a Google place ID. The remaining four names refer to search, details, photos, and availability with the lowest direct rate. Her inventory can also note that with DirectBooker the booking itself takes place on the hotel's official website.